Squeezing several paragraphs of guidance into one quoted argument has made a setup script unreadable at a fact-checking newsletter. The developer would like the agent's instructions to appear in the script as normal lines of text.

Multiline bodies suit the `ant` CLI's stdin input, which takes a full request body as a JSON or YAML document. A heredoc, the shell's inline block of input, keeps that document beside the command. In YAML, `system: |` opens a block for the multiline system prompt:

```bash
ant beta:agents create <<'YAML'
name: Research Agent
model: claude-opus-5-6
system: |
  You are a research assistant. Cite sources for every claim.
tools:
  - type: agent_toolset_20260401
YAML
```

Quoting the delimiter, as in `<<'YAML'`, disables variable expansion inside the body. Agents are a beta resource, and the `beta:` prefix makes `ant` send the appropriate `anthropic-beta` header automatically.